`/brief`, the briefing skill in the legal plugin of Anthropic's anthropics/knowledge-work-plugins repository, takes a mode as its argument, and its argument hint is `[daily | topic <query> | incident]`. The three invocations are:

```
/brief daily              # Morning brief of legal-relevant items
/brief topic [query]      # Research brief on a specific legal question
/brief incident [topic]   # Rapid brief on a developing situation
```

If the user names no mode, the skill instructs Claude to ask which type of brief is needed.